Ignoring information is easier when it is not on the page. So before any score is given, an application loses its name, contact details, photo, address, graduation dates, school names and unrelated personal details. What stays is the work record: job titles, employers, tenure lengths, responsibilities, tools and systems, certifications and stated availability. The ranking is built from that reduced copy, and candidates are identified again only afterward. Anthropic's hiring-screener skill, in the small-business plugin, calls this the anonymization pass.